The Baremetrics plugin for Claude includes three customer tools and a separate tool for events. Its customer tools are `list_customers`, `get_customer`, and `list_customer_events`, while `list_events` is the events tool. The plugin appears in the Claude marketplace and offers read-only access to Baremetrics SaaS analytics, so these four tools retrieve data rather than alter it.